Omitting a key and sending it as `null` produce different results when a Claude Managed Agents (beta) agent's multiagent settings are edited: omission preserves what is stored, while `null` restores the default for that key and for everything beneath it. The behavior comes from the level-by-level merge that `agents.update()` applies when both the stored block and the submitted block have the type `multiagent_20261001`. Partial updates must still state `type` on every object they include, as both objects do here:

```json
{
  "multiagent": {
    "type": "multiagent_20261001",
    "workflows": {"type": "disabled"}
  }
}
```